**We skipped Workload Identity Federation and gave the MCP tunnel Helm chart our own Secrets. I clicked Rotate token in the Console a minute ago. Am I done?**

Not yet, and you should finish quickly. Clicking **Rotate token** on the tunnel detail page invalidates the current token immediately. Put the new token in the Secret, then restart the Deployment:

```bash
kubectl -n mcp-tunnel create secret generic mcp-tunnel-token \
  --from-literal=tunnel-token='eyJ...' --dry-run=client -o yaml | kubectl apply -f -
kubectl -n mcp-tunnel rollout restart deploy/mcp-tunnel
```

Until the Secret is updated and the rollout completes, a pod that restarts with the old token can't reconnect, whether the cause is an eviction, a node drain, or an OOM kill. This procedure is for installs without programmatic access. MCP tunnels on Claude Platform are in research preview.